# Case Study: One Managed Agent, Different Credentials per Session

A Go service offers a GitHub assistant to two users, Alice and Bob, each with separate GitHub credentials. The team uses Claude Managed Agents (beta) and wants to know whether it needs two agents.

One agent is enough, because of how settings are divided between two calls. `anthropic.BetaAgentNewParams` carries `Name`, `Model`, `MCPServers` and `Tools`. `anthropic.BetaSessionNewParams` carries `Agent`, `EnvironmentID`, `VaultIDs` and `AsyncTools`. No credential is passed to `client.Beta.Agents.New`: the agent states which MCP server it uses by name and URL, and a vault, the store for that URL's credentials, is attached when a session is created.

The team creates the agent once during setup, stores its ID and version, and starts each session with the vault of the user being served:

```go
func startSession(ctx context.Context, client anthropic.Client,
    ref *anthropic.BetaManagedAgentsAgentParams, envID string, vaultIDs []string) error {
    _, err := client.Beta.Sessions.New(ctx, anthropic.BetaSessionNewParams{
        Agent:         anthropic.BetaSessionNewParamsAgentUnion{OfBetaManagedAgentsAgent: ref},
        EnvironmentID: envID,
        VaultIDs:      vaultIDs,
    })
    return err
}

ref := &anthropic.BetaManagedAgentsAgentParams{
    ID:      agent.ID,
    Version: anthropic.Int(agent.Version),
}
err = startSession(ctx, client, ref, environment.ID, []string{aliceVault.ID})
```

Bob's session passes `[]string{bobVault.ID}` instead. Since `VaultIDs` is a slice of strings, a session can also take several vaults, each containing credentials for MCP server URLs that the agent declares.

Sharing `ref` pins both users' sessions to the same agent version. A build on Go SDK 2.16.0 or earlier must write the union field as `OfBetaManagedAgentsAgents`. If one session needs a different model, system prompt or tools, the `agent_with_overrides` form of `agent` overrides them for that session only.